A nonprofit director who runs tutoring programs is interviewing education companies and asks each one whether it picked its AI supplier on technical grounds alone. For Solvely.ai, the answer on record is no. Beyond Claude's technical capabilities, Solvely found that it shared Anthropic's vision and values. Dr. Nick Yuan, Solvely's co-founder and AI Lead, said: "What really resonates with us is Anthropic's broader mission." He described working with Claude as "a true partnership in pursuit of something meaningful." In his words, Solvely is "not just using a tool" but "collaborating with a team that shares our commitment to making education more accessible and equitable for everyone." Yuan's statement appears in Anthropic's customer case study on Solvely.